**Q: We're drowning in our bugs channel. Reports pile up faster than we can triage. Do I have to tag Claude on each one by hand?**

No. Claude Tag can watch the Slack channel as standing work, an ongoing job that handles new reports as they arrive and opens drafts for whatever it can reproduce. Post a prompt like this in the channel:

```text
@Claude when a bug report lands in this channel, try to reproduce it. If you can, open a draft PR and tag the area owner; if you can't, reply with what you tried.
```

Keep both halves of that instruction. The if/can't branch means each report gets an answer, either a draft pull request or a list of what Claude attempted. The channel needs a code connection such as GitHub.